**`inline_agents: {"type": "disabled"}` restores the fixed roster**

`inline_agents` decides whether a Claude Managed Agents (beta) agent, or its workflow, may define agents of its own, and it is on by default. After a move from `coordinator`, which used listed agents only, to `multiagent_20261001`, disable it under `subagents` to keep the old behavior. With workflows on, disable it under `workflows` too and repeat the agents there, as in this Python SDK block:

```python
multiagent={
    "type": "multiagent_20261001",
    "subagents": {"type": "enabled", "predefined_agents": [reviewer.id],
                  "inline_agents": {"type": "disabled"}},
    "workflows": {"type": "enabled", "predefined_agents": [reviewer.id],
                  "inline_agents": {"type": "disabled"}},
}
```